**Why does our Claude client import `undici`?**

*I inherited a Node.js service built on the Anthropic TypeScript SDK. It passes an `undici` `Agent` next to `streamIdleTimeout`. Looks redundant. Can I delete it?*

Keep it if streams need to survive more than 5 quiet minutes. Two separate limits are in play. The SDK's `streamIdleTimeout` fails a started stream after 5 minutes without data by default, and Node's `fetch` has a 5-minute limit of its own. Changing the SDK option leaves Node's limit in place, so a 15-minute allowance raises both:

```typescript
import Anthropic from "@anthropic-ai/sdk";
import { Agent } from "undici"; // version 7

const client = new Anthropic({
  streamIdleTimeout: 15 * 60 * 1000,
  fetchOptions: { dispatcher: new Agent({ bodyTimeout: 15 * 60 * 1000 }) }
});
```

The `bodyTimeout` setting handles Node's side.